**"I hit an authentication error and couldn't finish this turn"**

This Claude Tag message, posted in a Slack thread, means Claude's own request failed an authentication check partway through the turn. Claude stopped at that point and kept the work done so far. The cause is usually temporary, for example a GitHub rate limit on the session's requests, and a retry a few minutes later clears it. A message that repeats points to something else: the session likely can't reach a repository it needs.